**Is it worth explaining reasons inside a skill?**

**Q:** I've always stripped the rationale out of my Agent Skill instructions and left bare commands, figuring that reasons are just wasted words for an agent. Is that the right habit?

**A:** Not for the flexible parts. Where an Agent Skill gives the agent room to choose, because several approaches are valid and the task tolerates variation, explaining *why* can be more effective than a rigid directive. An agent that understands the purpose behind an instruction makes better context-dependent decisions.

This advice applies to flexible instructions specifically. When an operation is fragile, consistency matters, or a specific sequence must be followed, the skill should still be prescriptive. Add reasons where the agent has to use judgment, and keep exact directions where it shouldn't deviate.